**`admit` and `outside_routes` in openshell-policy**

`admit` is the step in the openshell-policy reference (anthropics/claude-quickstarts) that refuses a Claude Managed Agents session using MCP servers, web search or web fetch, unless the session's profile sets `outside_routes`. That traffic never enters the NVIDIA OpenShell sandbox: Managed Agents dials MCP servers itself, and web search and web fetch run on Anthropic's side. The ceiling, the signed maximum of network access, therefore governs neither, and a self-hosted environment has no allowlist for MCP servers. The check runs when a work item arrives, so a session updated later is caught at the next one.